**Deployments and the self-hosted resource rule**

Deployments in Claude Managed Agents (beta) are bound by the same resource rule as sessions when their target is a `self_hosted` environment, one where tools run on your infrastructure. `memory_store` is accepted, while `file` and `github_repository` are rejected. The Console's deployment form offers no memory stores for these deployments, so attach the store with the API or an SDK.